Quick reminders have piled up in one unsorted place for a caterer who jots them down between events. He wants them put onto the boards where he plans his work, without dragging each one across by hand.

His pile sits in his Trello Inbox, and the Trello connector on Claude addresses it. The connector's Claude marketplace listing gives one of its uses as "Clean up and triage your to-do's automatically". With the Trello MCP server configured, Claude can interact with Trello boards, cards and tasks from a natural-language request, so the cleanup is a single sentence. The listing's example prompt is: "Move everything in my Trello Inbox onto boards." Among the connector's listed tools are trelloReadInbox and trelloWriteInbox, alongside read and write tools for boards, lists and cards.